The `list` option of a `ResourceTemplate`, the URI-pattern class in the Model Context Protocol (MCP) TypeScript SDK v2, controls whether the template's instances are enumerated. Given a callback that returns `{ resources: [...] }`, the instances appear in the response to `resources/list`. Setting it to `undefined` keeps them readable by URI but leaves them unlisted, as in this template:

```typescript
new ResourceTemplate("example://users/{userId}", { list: undefined })
```